The `expires_at` value on an API key tells when that key expires. The Claude Admin API, which lets an organization monitor and manage its API keys programmatically, includes it on each key in the response, next to fields such as `principal` and `scope`. For a key without an expiration, the field is present and holds `null`:

```json
{"expires_at": null}
```